**`batch.id` in the Claude API Rust SDK**

`batch.id` is the identifier on the batch that `create` returns when requests are submitted to the Claude Message Batches API from Rust. Store it at creation, because processing a batch can take up to 24 hours. The `retrieve`, `results` and `cancel` methods each take this ID as their argument.

```rust
let batches = client.messages().batches();
let mut batch = batches.create(requests).await?;
println!("Created {}", batch.id); // store it
```